**Helm commands to swap out a setup-created MCP tunnel CA?**

*Claude Enterprise. The setup token Secret exists and there's a free CA slot. What do I run?*

Null four keys in the `mcp-tunnel` Secret, then upgrade immediately. The patch is irreversible, and nothing can renew the server certificate until setup passes.

```bash
kubectl -n mcp-tunnel patch secret mcp-tunnel \
  -p '{"data":{"ca.crt":null,"ca.key":null,"ca-pending.crt":null,"ca-pending.key":null}}'

helm upgrade mcp-tunnel \
  oci://us-docker.pkg.dev/anthropic-public-registry/charts/tunnel:<chart-version>@<chart-digest> \
  -n mcp-tunnel \
  -f values.yaml &&
  kubectl -n mcp-tunnel rollout status deployment/mcp-tunnel &&
  kubectl -n mcp-tunnel get pods -l app.kubernetes.io/component=gateway
```

Stay on your recorded chart version and digest, with no further edit. On Argo CD, start a manual sync in place of the upgrade. These commands apply only if you supplied no certificate, meaning neither `caSecret` nor `serverCertSecret` is set.